**Measuring a session: the usage object in Claude Managed Agents**

A Claude Managed Agents session can span many turns, and the beta Sessions API totals what those turns consumed in `BetaManagedAgentsSessionUsage`. The object is cumulative across all turns, and each of its seven fields is optional.

Four fields concern tokens. `input_tokens` is the total input consumed, and `output_tokens` is the total output generated. `cache_read_input_tokens` counts the tokens read from the prompt cache. `cache_creation` covers the tokens used to create prompt cache entries and breaks them down by cache TTL, meaning the cache lifetime.

One field concerns time. `active_seconds` accumulates while at least one thread of the session is in running status, and the session's runtime cost is priced on this duration. When concurrent threads overlap, the shared time counts once. A separate object, `BetaManagedAgentsSessionStats`, holds a session's timing statistics, and `stats.active_seconds` measures differently: it adds up each thread's own active time.

The last two fields depend on tracking being available. `list_cost` is a `BetaMonetaryAmount` or null, and it gives the cumulative cost of the session across all turns at public list rates. It is absent until cost tracking is available for the session. `server_tool_use` is a `BetaManagedAgentsServerToolUsage` or null, and it reports cumulative use of server-executed tools, with invocation counts broken down by tool. It is absent until server-tool tracking is available for the session.

The three token totals use the `int64` format, while `active_seconds` is a `double`.